**Q: I want my web app to post a greeting in the Zoom meeting chat. If I remember correctly, setting the user ID to zero sends it to all participants. Is that so?**

Yes. With the Zoom Meeting SDK Web Client View, the full-page meeting interface driven by the `ZoomMtg` global object, a chat message goes out through `ZoomMtg.sendChat`. The call takes the text in `message` and a `userId`, and the Client View skill in the Zoom plugin for Claude notes that `userId: 0` means everyone. Incoming chat messages arrive separately, through the `onReceiveChatMsg` event.

```javascript
ZoomMtg.sendChat({
  message: 'Hello!',
  userId: 0  // 0 = everyone
});
```